Four architects at a small studio are working on a library renovation. Each keeps a personal copy of the client brief in Claude, and they email one another whenever a document changes. They want one place where all four can add material and ask questions.

A shared classic Claude project gives them that. In one, multiple members can contribute documents, create chats, and work together within the same project environment.

Two conditions apply. Sharing a project with other members of the organization is available only on Team and Enterprise plans, so the studio needs one of those. It also works only for classic projects: projects on the new version (beta), where Claude splits one conversation into parallel cloud threads, can't be shared with other members. For the library job, the architects should therefore use a classic project.